**A catalogue of early Claude Code plugins**

Anthropic traced the idea for Claude Code plugins to its users. People were combining slash commands, agents, MCP (Model Context Protocol) servers, and hooks into more and more powerful setups, and they wanted a way to hand those setups to teammates and the wider community. A plugin packages such customizations so that they install with one command. When Anthropic announced plugins on October 9, 2025, it pointed to examples from both the community and its own work.

**From the community**

Anthropic said that community members were leading the way with marketplaces, the curated collections from which plugins are discovered and installed. It singled out two:

- *Dan Ávila*, an engineer, offered a marketplace with plugins for DevOps automation, documentation generation, project management, and testing suites.
- *Seth Hobson*, also an engineer, had curated over 80 specialized sub-agents in his GitHub repository and made them available through plugins.

**From Anthropic**

The example plugins that Anthropic developed addressed these areas:

- PR reviews
- Security guidance
- Claude Agent SDK development
- Creating new plugins, handled by what Anthropic called a meta-plugin

Anthropic also invited users to try feature-dev, a multi-agent workflow that it uses in developing Claude Code. Installing it means adding the `anthropics/claude-code` marketplace and then installing the plugin:

```
/plugin marketplace add anthropics/claude-code
/plugin install feature-dev
```